A Bundle's instructions never show up in the settings of a Slack channel or workspace in the Claude Tag API, not even when you read what applies in a channel. Channels and workspaces have their own instructions, with different accepted values. Text with no visible character clears a channel's or workspace's instructions, while Update Bundle answers non-empty text of that kind with `400`. The API is in beta for Claude Enterprise organizations only.